**Q: I assumed a library for a modern AI API would need a recent JDK. We're still on Java 8. Do we have to upgrade before we can use the Anthropic SDK for Java?**

No upgrade is needed for this library. The Anthropic SDK for Java, which lets Java applications call the Claude API, lists its requirement as Java 8+. Java 8 is the minimum, and later versions meet the requirement too. A project on Java 8 can therefore add the `com.anthropic:anthropic-java` dependency through Gradle or Maven. Only a project on a Java version older than 8 falls short of the requirement.